Which classes should an `instanceof` check name when a PHP loop reads a Claude stream? That depends on where the stream came from. These imports suit `$client->messages`:

```php
use Anthropic\Messages\RawContentBlockDeltaEvent;
use Anthropic\Messages\TextDelta;
```

A stream from `->beta->messages` has different event and delta classes in the Anthropic PHP SDK. Their names carry the prefix `Beta`, and their namespace is `Anthropic\Beta\Messages` in place of `Anthropic\Messages`.